**Keep your own copy of a threaded conversation**

An application that uses async tools on a Claude Messages API message thread needs its own copy of the conversation, because recovery depends on it. When a thread rejects a tool result, start a new thread with a create request that holds the replayed conversation plus that result. Any result that is valid in a request without `thread` is valid there too. One replay may not be the last: the replacement thread can expire, and some threads fail again on every request with a later result. The error in question is the 404 with code `thread_not_found`.